A data analyst's bot answers fine on her own machine, yet the cloud agent can't seem to reach it.

In Agent Battle, the Claude Managed Agents workshop in anthropics/cwc-workshops, the agent reaches the local Minecraft bot through a connection that the bot opens outbound. The `/cwc-fix` command says that a bot reachable locally with a relay status of `"connected":false` has lost its outbound WebSocket to the event server. The `[relay]` lines in `/tmp/mc-bot.log` show what is happening:

```bash
grep '\[relay\]' /tmp/mc-bot.log 2>/dev/null | tail -10
curl $EVENT_URL/api/config
```

Lines reading `reconnecting in Ns` mean the bot is retrying. If the second command shows that the event server is up, the instruction is to wait about 30 seconds. Should the connection still be down after that, the next step is `./setup.sh --restart`.